**The pool's principal set as a boundary target**

The workload identity pool's principal set holds all identities in the pool. It is the binding target for a Principal Access Boundary policy when a Claude Tag Google Cloud connection has no service account, meaning Claude acts as the federated identity with IAM roles granted to it directly. The policy, which is optional, limits Claude's reach to the organization, folders, or projects it lists. Connections that use a service account bind the policy to a different set, that of the service account's project.